`Diagnostics` is the request field in the Anthropic Go SDK that carries cache diagnostics for Claude API prompt caching, and it is sent on every turn of a conversation. Its type is `anthropic.DiagnosticsParam`. On each turn after the first, its `PreviousMessageID` holds the ID of the previous message, wrapped with `anthropic.String`.

```go
Diagnostics: anthropic.DiagnosticsParam{PreviousMessageID: anthropic.String(previous.ID)}, // later turns
```

The first turn also sends the field, with an explicit null as the ID.